Six kinds of information are gathered from a developer whose Zoom Meeting SDK integration is failing, in this order:

1. the SDK and the platform
2. Client View or Component View, on the web
3. join or start, and the role
4. the exact input values
5. the symptom bucket
6. minimal steps to reproduce, plus logs

This sequence comes from "Meeting SDK Triage Intake (What to Ask First)", a reference file in the partner-built Zoom plugin for Claude in the anthropics/knowledge-work-plugins repository.